**Q: For a slash command that uses MCP tools, the "does the server start" check only applies to stdio servers, correct?**

Yes. The Command + MCP integration scenario, in the testing-strategies reference of the command-development skill (plugin-dev plugin for Claude Code), attaches that condition to the first of its three checks. The aim is to verify that the MCP server is accessible. After invoking the command, you confirm that the server starts if it is a stdio server, that the tool calls succeed, and that their results are included in the output:

```bash
> /mcp-command
# Verify:
# 1. MCP server starts (if stdio)
# 2. Tool calls succeed
# 3. Results included in output
```